`request_id`, a field in the body of an Inference hooks request, is always equal to that request's `webhook-id` header. Both hold the unique identifier of the delivery that Anthropic sent to the AI security server, the HTTPS service that returns allow or deny verdicts for a Claude Enterprise organization (Inference hooks are not offered to others). A Python `http.server` handler can read it from either place:

```python
import json

raw = self.rfile.read(int(self.headers.get("Content-Length", 0)))
from_header = self.headers.get("webhook-id")
from_body = json.loads(raw)["request_id"]  # equals from_header
```